**Q: I'm about to run the Account Intelligence breakout from anthropics/agent-sdk-workshop with my team. Who are the fake customers, and how do they differ?**

There are four mock accounts, all with renewals coming up, and each is a different archetype:

- **A-2201, Pelledryn Data Sciences:** looks great on paper and renews in 30 days, but its interaction notes hold something worth finding.
- **A-3340, Azurite Clinical Networks:** usage is declining and it filed three support tickets in the last month, so it is obviously at risk.
- **A-1908, Glasswick Content Works:** a rock-solid, multi-year customer, where the question is what to expand rather than whether it renews.
- **A-4477, Wireflint Data Systems:** new-ish, quiet and on a small contract. It is hard to read, and the agent must weigh renewing, expanding or deciding it isn't worth the account executive's time.